**`/copy`, `/export` and `/bookmarks` in the Claude Code VS Code extension**

These three commands are typed in the prompt box:

- `/copy` copies the latest response. For any other response, hover over it and click **Copy response**.
- `/export` copies the whole conversation as plain text or saves it to a file.
- `/bookmarks` lists the current session's bookmarks; select one to reread it next to the conversation.

A bookmark is a response saved to come back to. Create one by hovering over the response and clicking **Bookmark response**.